**Ranking errors in an on-call runbook**

The runbook at a dental-supply distributor treats every failed call to its prompt-checking server as equally urgent. The company uses Inference hooks, the Claude Enterprise feature that holds prompts and tool calls until your AI security server returns allow or deny. A better ranking follows the circuit breaker, which trips on sustained failures and stops enforcement.

Read the type of each entry under **Recent errors** on the Inference hooks settings page:

* Counted by the breaker: `DlpWebhookTimeoutError`, `DlpWebhookStatusError`, `DlpWebhookResponseError`, `DlpWebhookDisallowedAddressError`.
* Not counted: `DlpWebhookTransportError`, `DlpWebhookBlockedError`, `DlpWebhookRelayError`.

The split matters only while verdicts are enforced. With **Mode** set to **Shadow mode**, where the server returns verdicts but a deny blocks nothing, none of the seven types moves the breaker toward a trip.